**No fallback credit error in best-effort mode, so was the credit applied?**

I was told that redeeming a fallback credit from a `limited` cloud sandbox (Claude Managed Agents, beta) fails with a 400. My Messages API retry uses best-effort mode and went through without complaint. I take it the credit worked?

**Answer:** The missing error doesn't show that. In best-effort mode, the Claude API does not return the 400 that includes `cannot be redeemed from a sandbox with restricted network access; retry without it`. A retry that has no appended assistant message then runs at the normal price. Code that watches for that 400 will therefore see nothing in this mode. The fix for a Messages API request that can't redeem its credit is to move the call out of the sandbox.